**Before you create an API key for your agent service**

A service that starts agent sessions needs some way to authenticate to the Claude API, and an API key is the second choice. For Claude Managed Agents (beta), first see whether the service can authenticate through federation. If so, set up a Workload Identity Federation rule and enable it in just one workspace. If not, create the key, and restrict its scope to one workspace.